A sheet-metal estimator ends most afternoons with bullet points such as "packaging" and "revision." He still has to turn them into a message before the customer can respond.

The `customer-inquiry-intake` skill in Anthropic's Claude for Manufacturing plugin tells Claude to draft the open questions as an email, not a checklist. The draft is text the estimator can actually send. The questions come in the order a person would ask them, with enough context that the customer can answer without opening the file again. The skill's registers reference describes a bulleted list of field names as a to-do list for the estimator, and says a short, clear note is what gets the answer back today. It names getting the answer back today as the metric this chain ships against.